**Can a counter pair batch answers with my inputs?**

*I keep product names in a `List<string>` and send one Claude request per name in a message batch from C#. My plan is to increment `i` while reading results and look up `names[i]`. Any catch?*

There is one, and it breaks the plan. `ResultsStreaming` in the Anthropic C# SDK can yield results in any order, so the third item you read may answer any of your requests. The dependable link is `item.CustomID`, which carries the label you assigned to `CustomID` when you submitted that request. Key your inputs by that label:

```csharp
// namesById: Dictionary<string, string>, filled as you assign each CustomID
await foreach (var item in client.Messages.Batches.ResultsStreaming(batch.ID))
{
    var name = namesById[item.CustomID];
    Console.WriteLine($"{item.CustomID} answers {name}");
}
```